**I saw that Microsoft 365 sessions left beta in the Compliance API. Same for Claude in Chrome?**

Those were separate changes. On September 18, 2026, the Compliance API local session endpoints began returning transcripts of Claude in Chrome sessions in beta, for Claude Enterprise organizations. The out-of-beta change on September 24, 2026 applied to Claude for Microsoft 365 sessions in Excel, PowerPoint, Word and Outlook.

Claude in Chrome sessions carry the `product_surface` value `claude_in_chrome`, while the Microsoft 365 values begin with `office_agents`. To retrieve the Chrome transcripts, use your existing Compliance Access Key with the `read:compliance_user_data` scope.